Mappings, goals and segments each have a search tool in one analytics plugin for Claude, named searchMappings, searchGoals and searchSegments respectively. The same plugin also has getPageGroupsForMapping and a tool written with a hyphen, list-projects. That plugin is Contentsquare, listed in the Claude marketplace on claude.com with 21 tools in all.